**I'm going to a concert and want to stay close by. I assumed the trivago MCP server only searches by city name. Is that right?**

No, a city is only one of the options. The trivago MCP server, offered through the Trivago listing in the Claude marketplace, searches by travel dates and location, and the location can be broad or narrow. At the broad end it accepts countries and cities. At the narrow end it accepts specific venues, landmarks or other points of interest, so the concert venue itself can serve as the location alongside the dates of the trip. The search also extends beyond hotels to other accommodations.